Approval on the user's mobile phone is how one Claude marketplace listing says a person remains in control while their agents do banking work. The work it names comes in three kinds: performing operations, managing piggy banks (called "cofrinhos" in the Portuguese text) and consulting balances in real time. This is PicPay's account of what the PicPay plugin allows.